While reviewing network logs, a platform engineer at an online retailer sees two nearly identical addresses on `api.anthropic.com`, one ending in a job ID and the other with an extra word after it. She wants to know why a colleague's script calls both. They belong to the Claude API's Message Batches feature. The shorter one is the Retrieve a Message Batch endpoint (`GET /v1/messages/batches/{message_batch_id}`, beta reference), which returns the batch object. The longer one comes from that object's `results_url` field. In the example response, it is the batch's URL with `/results` appended:

```json
"results_url": "https://api.anthropic.com/v1/messages/batches/msgbatch_013Zva2CMHLNnXjNJJKqJ2EF/results"
```

The script uses the first address to poll for completion and requests the `results_url` address to access the batch's results.